A property-management firm ends a trial of its internal lease-drafting helper. The developer plans a tidy exit: change the workspace's retention settings and assume that the trial's prompts and replies vanish with the change.

That plan fails once the organization has access to Enterprise Frontier Safeguards (EFS), a beta feature, on Claude Models on Google Cloud (Anthropic managed). Getting access means that any workspace configured to retain data may keep copies of API requests and responses. This holds whether the workspace retains data in Anthropic-managed storage or in the firm's own bucket. Reconfiguring workspace or organization settings later leaves the copies already kept in place.

The developer should therefore review which workspaces retain data before anyone accepts the EFS terms. The review covers every such workspace, including those that aren't planned for EFS.